Priya has written her first Model Context Protocol (MCP) server in Python, a small program that exposes two document tools. To see whether it works, she has been wiring it into a half-finished chat application and hunting through that app's logs every time something breaks. Most of her afternoon goes to the app instead of the server.

The Python MCP SDK removes that detour. It ships with the MCP Inspector, a browser-based tool for debugging and testing an MCP server in real time, with no full application attached. Priya starts it from her project with:

```bash
mcp dev mcp_server.py
```

She then opens the local URL it prints, connects to her server, and runs each tool by hand. The current `mcp dev` launches Inspector version 2, which needs Node.js 22.19 or later.